`description` is an optional string field in the YAML frontmatter (the metadata block at the top of the file) of a Claude Code slash command. It says what the command does, and Claude Code shows it in `/help` output. If the field is omitted, it defaults to the first line of the command prompt. The plugin-dev frontmatter reference recommends a maximum length of about 60 characters for `/help` display.

```yaml
description: Review code for security issues
```